**How do I tie a Managed Agents preview delta to the final message? I assumed each delta had its own ID plus a parent reference.**

There is only one ID in play. In Claude Managed Agents, the live-preview events `event_start` and `event_delta` carry no `id` and no `processed_at` of their own. The sole identifier on them is the `id` of the event being previewed, and it appears in three places that always hold the same value:

- `event_start.event.id`
- `event_id` on every `event_delta`
- `id` on the buffered event, such as the finished `agent.message`

If `event_start` announces `sevt_01abc...`, each delta for that message repeats `sevt_01abc...`, and so does the buffered message. Match on that value, and don't expect it to distinguish one delta from another.